**Since RAINN uses Claude, doesn't Claude read survivors' messages to strip out personal details?**

It doesn't, according to William Bondurant, CTO of RAINN (the Rape, Abuse & Incest National Network). RAINN built its own pipeline, with Claude Code's help, that redacts personal details in real time and keeps messages from being logged or stored. Claude Code helped build the pipeline, but Bondurant told Anthropic: "The redaction runs entirely in our own system; the survivor's message is never sent to or stored by Claude." His example was an address. If a survivor types "I live at 123 Maple Lane," RAINN has to redact and wipe it so that it isn't transmitted, logged or stored.